**Where the `/artifacts` list comes from**

The `/artifacts` command in Claude Code gets its list from your claude.ai account. Because of that, it works in a new session, and it works after `/clear`, when the link to an artifact (a live page published from a session) has scrolled out of the terminal. A browser offers a related view: the gallery at claude.ai/code/artifacts lists the artifacts you've created.